**Q: I've built multi-agent systems before and mostly care about delegation. Which part of the Agent SDK workshop's guided demo covers it?**

Stage 2. In `01-guided-demo` of Anthropic's `anthropics/agent-sdk-workshop` repository, flipping `ENABLE_SUBAGENTS` in `config.py` makes the briefing agent delegate to specialists, called sub-agents. They are specified in Python as `AgentDefinition` specs in `subagents.py`, which is the file to look at during this stage. One of them is a fact-checker, and the demo's interlinked mock company data gives it something real to verify.

Even with prior experience, note the intended order: the switches are flipped one at a time, so Stage 2 follows the all-off baseline and Stage 1 (`ENABLE_TOOLS`). Run `./workshop demo` from the repository root to see the change.